**Keeping sessions away from the proxy's stored secrets and keys**

To stop sessions from reading secrets and keys as the self-hosted Agent Proxy for Claude Code, deny them the hosts where such values are stored. On AWS, that means services such as Secrets Manager, Systems Manager, and KMS. On Google Cloud, it means services such as Secret Manager, Parameter Manager, and Cloud KMS. The place to exclude them is `allowed_hosts` on any entry that uses the proxy's own identity, `aws_credentials` or `gcp_access_token`. Exclude them even if the best-effort blocking variable `SELF_HOSTED_AGENT_PROXY_BLOCK_DANGEROUS_CLOUD_CALLS` is already set.